An engineer at a logistics firm finds that the Ruby library she uses for the Claude API cannot represent a value that came back in a response. Her first impulse is to patch the model class by hand and send a pull request to anthropics/anthropic-sdk-ruby.

The repository's CLAUDE.md prefers an upstream fix over a local patch, since much of the `anthropic` gem is generated from the OpenAPI spec. It sorts problems into two groups:

- The OpenAPI spec is the place for a missing parameter, an out-of-date doc string, or a response the models can't represent, such as a missing required field, an unknown enum member or a nullability mismatch.
- The generator is the place for broken generated infrastructure in `lib/anthropic/internal/**`: transport, retries, SSE and multipart handling, and coercion.

Her unrepresentable response falls in the first group, so the fix belongs in the spec.